**We added a new MCP scope months after setup. What about existing agents' Keycloak users?**

*The role and client scope are created and attached to the deployment's client. Anything left before agents on our self-hosted Claude Managed Agents deployment use it?*

Two tasks remain for a scope added after the first setup of a Keycloak realm that accepts the deployment's workload authorization grants. First, assign the new scope's role to any users that the scope's agents already have. Second, run the role removal test: for each role, remove only it from a test agent's user, call a tool that needs it in a new session, and check that the session's deployment log has `did not accept`. Undo the change and confirm that the call works. During the first setup, you skip this step.